Bringing a high-resolution screen to a suggested size for computer use involves two kinds of data: the images and the coordinates. Developers who want to see both scaled from higher resolutions to the suggested ones, which do not exceed XGA/WXGA, have a reference in the anthropics/claude-quickstarts repository. It is the implementation of the `computer` tool in the Anthropic Computer Use Demo.